When an order is stuck, a user can ask Claude for the reason and for the exceptions on that order. Other suggested questions concern the stock of one SKU (a stock keeping unit) across all locations, the setup of the account's routing rules, and the mapping of a field to a connected system. These examples come from the Claude marketplace listing for the Pipe17 connector, which links Claude to the Pipe17 order management system.